**Telling External Storage errors apart in the Claude API**

Different failures in the Claude API's External Storage beta, where organizations register buckets from their own cloud accounts, have their own error details objects. Some of the identifying codes begin with `external_storage_`, such as `external_storage_in_use`, `external_storage_in_workspace_policy` and `external_storage_not_available`. Others begin with `storage_`, including `storage_already_registered`, `storage_attach_limit_reached` and `storage_capacity_reached`. The codes `grant_required`, `invalid_storage_arn` and `provider_not_allowed` are defined as well. Every one of these objects states its code in the `error_code` field:

```
error_code: "invalid_storage_arn"
```